**A settings slider for how long a job may run**

An admin panel for a podcast show-notes service needs a slider that controls how many minutes Claude works on one request before pausing. The developer, using `claude-sonnet-5-6`, has to decide where the slider starts and ends.

The matching control is `server_timeout_minutes`, a top-level request field that shortens the 60-minute default server timeout. It takes an integer from 15 to 60 and must be sent with the beta header `resumption-2026-10-08`. That header belongs to Resumable Messages, a beta in which a paused turn can return a resumption token for continuing it.

This service runs on Claude Models on Google Cloud (Anthropic managed), so the slider should span only 15 to 29. A request there can end after 30 minutes with no token, and the pause has to come sooner. The top position sends:

```json
"server_timeout_minutes": 29
```